**Header, query string or body: is it one escape hatch or several for untyped parameters?**

*I remember the Anthropic Java SDK having some "additional" method for parameters it doesn't model, but the name escapes me, and I may need it in more than one part of the request.*

There are three methods, one for each location in the HTTP request:

- `putAdditionalHeader` sets a header.
- `putAdditionalQueryParam` sets a query parameter.
- `putAdditionalBodyProperty` sets a property in the request body.

Choose by where the parameter has to travel. The SDK's types cover the documented Claude API, and these methods let you work with undocumented or not yet supported parameters without leaving the SDK. The counterpart for undocumented properties in a response is `_additionalProperties()`.